**Q: My company has artifacts enabled, but I don't want Claude Code publishing pages from my sessions. Can I opt out myself?**

Yes. You can turn off artifacts, the pages Claude Code publishes to claude.ai, for your own sessions regardless of your organization's setting. Any one of these works:

- In `/config`, turn the **Artifacts** row off, which writes `"enableArtifact": false` to your user settings.
- Set `"enableArtifact": false` in a settings file. The deprecated `"disableArtifact": true` also turns artifacts off.
- Set the environment variable `CLAUDE_CODE_DISABLE_ARTIFACT=1`.
- Add `Artifact` to `permissions.deny`.

The settings file version looks like this:

```json
{
  "enableArtifact": false
}
```